`/etc/claude-code/managed-settings.json` holds Claude Code managed settings on Linux and on Windows Subsystem for Linux (WSL). These settings are an administrator policy for Claude Code and are separate from the Claude Desktop configuration. Before adding a key or environment variable that a guide for Claude Desktop on third-party (3P) asks for, an administrator checks this path to see whether the machine or WSL distribution already has managed settings.